Is Claude Sonnet 4.5 still available on the Claude API? I haven't checked in a while.

No. Anthropic retired Claude Sonnet 4.5 on the Claude API, according to a Claude changelog entry dated Nov 30, 2026. Retirement here means the model no longer answers requests: anything sent to Claude Sonnet 4.5 through the Claude API now comes back as an error. The entry, labeled Deprecated and titled "Claude Sonnet 4.5 is now retired," tells developers to move any app that still calls the model over to Claude Sonnet 5.5, which Anthropic recommends as the replacement.